**Two Ways to Adopt Claude in an Organization**

Anthropic's Claude enterprise solutions page divides enterprise adoption into two routes. One puts Claude in the hands of a company's own employees, and the other builds Claude into the products that the company makes. Anthropic says that the same frontier models power every surface, from business apps to developer tools.

The workforce route is Claude Enterprise. Every employee gets secure access to Chat, Claude Cowork, Claude Code and the company's connectors, which link Claude to other tools in the company's stack. IT and security teams receive admin controls, management and visibility.

The product route is Claude Platform, which gives developers access to the Claude API so that they can build AI-enabled products, services and agents. Anthropic describes the platform in three layers:

1. **Primitives** are the building blocks for integrating Claude. They include the Messages API and tools, and developers have full control over every layer.
2. **Harnesses and infrastructure** cover what a team needs to ship production-grade agents, including Claude Managed Agents.
3. **The operating system** is the set of controls for deploying and managing agents across an organization, including authorization, governance and observability.

Anthropic also states a data commitment for enterprise customers: their prompts, data and results are not used to train its models by default. The words "by default" are part of the statement, and Anthropic directs customers to its Trust Center to review its data practices.